**The Agent SDK workshop's basic evaluation routine**

Anthropic's Agent SDK workshop recommends a three-step routine for judging whether an agent built with the Claude Agent SDK for Python is any good:

1. Write down 5–10 test prompts that cover what the agent should handle.
2. Run them after each config change and score pass or fail manually.
3. Look for regressions, for example whether enabling a sub-agent (a worker the main agent delegates to) made something worse.